**Q: Need to give Claude Fable 5.2 new instructions halfway through a conversation. Can I just edit the system prompt?**

Don't edit it. Changing `system`, `tools`, or an earlier message in a conversation you then resume can fail the prefix check, and Claude Fable 5.2 answers a failed check with a 400 error.

Two routes leave the earlier content untouched. The first is to write the new instructions into the newest turn of the conversation. The second depends on availability: where mid-conversation system messages are supported, you can append a system message carrying the new instructions to the conversation. In both cases you add material at the end and rewrite nothing that came before.